**Keeping the database credential out of the Claude apps gateway's Postgres URL**

To keep a PostgreSQL password out of the connection URL that the Claude apps gateway uses, give it a field of its own in `gateway.yaml`. That field takes any characters, and when the URL also carries credentials, the separate value wins. It is `store.password`, the recommended home for the credential. A similar override exists for the login name: setting `store.username` replaces the user named in `store.postgres_url`. Neither field is required.

```yaml
store:
  postgres_url: ${POSTGRES_URL}
  password: ${file:/var/run/secrets/db-password}
```